Planning welcome automations, abandoned cart automations and win-back automations for a BigCommerce store is one use of a plugin in the Claude marketplace. Measuring incremental orders and profit is another use of the same plugin, according to its listing. Both belong to BigCommerce Sales & CRO - Automations.app, whose ten skills include email marketing and conversion rate optimization (CRO).